**Could someone paste a working curl command for seeing which RBAC groups have Claude Code managed settings? I just want to test it from my terminal.**

This one does it:

```bash
curl https://api.anthropic.com/v1/organizations/claude_code/managed_settings/rbac_groups \
    -H 'anthropic-version: 2026-10-21' \
    -H 'anthropic-beta: ce-claude-code-managed-settings-2026-10-06' \
    -H "Authorization: Bearer $ANTHROPIC_API_KEY"
```

Set `ANTHROPIC_API_KEY` to an organization-level Admin API key with the `read:claude_code_managed_settings` scope. Keep the `anthropic-beta` header, because the call returns `404` without it, and it also returns `404` if your organization isn't enabled for the beta. The Claude Code Managed Settings API is available to Claude Enterprise organizations only. A successful response lists summaries of the RBAC Groups that have settings, highest precedence first.